A junior developer closes a security hole on Friday and learns on Monday that a feature elsewhere in the app stopped working. Anthropic's case study on Semgrep calls this a common problem: fixing a vulnerability breaks existing functionality. Semgrep, a cybersecurity company using Claude in Amazon Bedrock, credits Claude's contextual understanding with helping developers implement more comprehensive fixes. Staff Engineer Bence Nagy put it this way: "Claude provides additional detail on what developers need to check after implementing a fix and how to adapt other parts of their project." The guidance thus covers two things beyond the fix itself, follow-up checks and changes needed elsewhere, and the case study says this approach prevents the breakage. Claude 3.7 Sonnet is the only version the case study names.